**A cap that looks a hundred times too high, or missing**

Lucia, a bookkeeper at an architecture practice, opens a report and sees one colleague's limit shown as $50,000 and another's as "unlimited". Neither figure seems right.

Both come from misreading `amount` in a `BetaSpendSummary`, the per-member effective-limit row found in `spend_summary` when the Claude API's beta organization API denies a spend limit increase request. The field is a non-negative integer written as a decimal string, in the minor unit of `currency`. For USD that unit is cents, so `"50000"` means $500.00.

A `null` value says only that no limit applies for that row's `period`. Periods resolve independently of each other, so a member with a null daily amount may still be capped weekly or monthly. Lucia's report should divide USD amounts by 100 and label null as "no limit for this period".